**I just connected a GitLab repo as a marketplace, and `last_sync_ended_at` already has a timestamp although nothing has synced. Bug?**

That's expected. For a connected repository that has not synchronized yet, the Claude Enterprise Plugins API fills `last_sync_ended_at` with the time the marketplace was created.

Once synchronization has run, the field holds when the most recent attempt finished, whatever its outcome, so a failed attempt sets it just as a successful one does. Read `sync_status` beside it to learn the result; that field is `null` until a synchronization is first attempted. For a marketplace that is not synchronized at all, `last_sync_ended_at` is `null`.